`Anthropic\Messages\ThinkingBlock` is the class to import when PHP code prints Claude's reasoning along with its answer. In the Anthropic PHP SDK, thinking blocks precede the text block in `$message->content`, so a single loop outputs them in that order. The test `$block->type === 'thinking'` works too, but `instanceof` narrows the type for PHPStan.

```php
use Anthropic\Messages\ThinkingBlock;

foreach ($message->content as $block) {
    if ($block instanceof ThinkingBlock) {
        echo $block->thinking;
    } elseif ($block->type === 'text') {
        echo $block->text;
    }
}
```